An infrastructure engineer runs Claude Code's self-hosted runner on his own machines and redeploys them often. Each redeploy sends SIGTERM to the orchestrator process, and he wants work already underway to get a chance to complete before the process goes away.

Claude Code 2.1.299 added the `--shutdown-drain-sec` flag to `claude self-hosted-runner orchestrator` for this. When the orchestrator receives SIGTERM, it stops polling. It then gives the poll in flight and any running spawn hooks up to the number of seconds passed to the flag to finish. The value is an upper limit on that grace period: with 30, for example, in-flight work gets at most 30 seconds. He picks a number that suits how long his spawn hooks usually take and adds the flag to the command that starts the orchestrator.